**Zoom Team Chat access token expired. Now what?**

Use the refresh token to get a fresh access token. That is the first move recommended by the Team Chat OAuth troubleshooting guide in the Zoom plugin, which is partner-built and lives in Anthropic's knowledge-work-plugins repository. The access token is the credential your app sends with Team Chat API calls, and the refresh token is the one used to renew it. If the refresh itself fails, the guide says the user likely needs to reauthorize. The order is therefore to attempt the refresh first, and to ask the user to authorize the app again when that attempt does not work.